A customer success manager learns too late that a client had hinted at leaving during a call weeks earlier. Down the hall, a product lead complains that requests for missing features never reach her. Both want what customers say to arrive at the right desk.

Attention's sales platform routes intelligence across teams based on what Claude finds in conversations, according to Anthropic's case study. It does not rely on fixed keyword rules: Claude interprets the conversation, and Attention's platform routes the result. When Claude detects a sentiment or keyword that signals churn risk, meaning a customer may leave, it triggers an alert to the Customer Success team. When a customer mentions a feature gap, the system extracts that snippet and routes it to the product team's tracking system. Attention built the routing system, and it integrated Claude Haiku, Sonnet and Opus.